**Comparison: ankra-ai-gateway and ankra-alerts-webhooks**

Two skills in the Ankra plugin for Claude both involve Slack and Microsoft Teams, which makes them easy to confuse. The plugin itself is a Claude marketplace listing for building, shipping and operating Kubernetes with Ankra. Its connector, also called Ankra, points at platform.ankra.app and connects the hosted Ankra MCP server.

| | `ankra-ai-gateway` | `ankra-alerts-webhooks` |
|---|---|---|
| Purpose | Configures Ankra's AI Gateway | Routes Ankra's platform notifications |
| Shared services | Slack, Microsoft Teams | Slack, Microsoft Teams |
| Other services | GitHub, GitLab, Bitbucket | Discord, PagerDuty, a custom webhook |
| What is set up | Ask/Agent safety modes, AI code review | Destinations, routing rules |

The gateway skill deals with how Ankra's AI is configured on each connected service. Its safety modes, Ask and Agent, apply per connection. Its AI code review covers every pull request and takes rules defined per repository.

The alerts skill deals with delivering notifications from the platform. A destination is either a webhook URL or a bot channel. Routing rules filter the notifications, and the kind of notification is one of the filtering criteria.

The non-overlapping services give a quick way to tell the two apart. A task that mentions GitHub, GitLab or Bitbucket pull request review falls under `ankra-ai-gateway`. A task that sends platform notifications to PagerDuty, Discord or a custom webhook falls under `ankra-alerts-webhooks`. For Slack or Microsoft Teams, the deciding question is whether the goal is configuring the AI Gateway or receiving notifications.